**Subagent limits in the Claude Agent SDK on Claude Opus 5**

`CLAUDE_CODE_MAX_SUBAGENT_SPAWN_DEPTH`, `CLAUDE_CODE_MAX_CONCURRENT_SUBAGENTS` and the budget option (`maxBudgetUsd` in TypeScript, `max_budget_usd` in Python) cap how deeply subagents nest, how many run at once, and how much a query spends. Subagents are separate agent instances that the main agent spawns for subtasks. These three limits matter most on queries that run Claude Opus 5, because Opus 5 delegates more readily than earlier models. They work as described in TypeScript SDK v0.3.219, Python SDK v0.2.127 and later.

```python
options = ClaudeAgentOptions(
    allowed_tools=["Read", "Grep", "Glob", "Agent"],
    env={
        "CLAUDE_CODE_MAX_SUBAGENT_SPAWN_DEPTH": "1",
        "CLAUDE_CODE_MAX_CONCURRENT_SUBAGENTS": "5",
    },
    max_budget_usd=5.0,
)
```